**With hindsight, what's the first thing Anthropic's Sachin Malhotra would change about scaling their test selection service?**

He would account for what he calls the AI exponential. In his September 14, 2026 article on scaling test impact analysis at Anthropic, Malhotra imagines being sent back to October 2025, when the service that picks which tests run on each change was already showing strain. His reasoning is that CI jobs increase exponentially as two things happen: the average number of agents per engineer rises, and accelerated PR approval becomes more sophisticated. He says he would have approached this project and others differently with what he now knows.